A CRM administrator at a wealth firm has set up who can see which client records in Salesforce. Advisors now want that relationship history available when they work in Claude, and she asks whether her settings would still count.

A quote about Salesforce in Anthropic's announcement of Claude for Financial Advisors, originally published September 14, 2026, speaks to this. It said that connecting Salesforce to Claude lets the relationships firms have built on the platform "travel with the advisor, within the permissions and controls they already have in place." The reason given was that advisors do their best work with the full picture of a client in front of them.

The link is made through a connector, which lets Claude access a tool that advisors already use. Anthropic listed Salesforce among the connectors already available in Claude, alongside Microsoft 365, DocuSign, Box, S&P Global and Morningstar.